A member in claude.ai might receive **Can view** from one custom role and **Can manage** from another. On the Security posture page, **Can manage** wins, because the earliest matching source in a fixed order applies, and only **Owner**, **Primary owner**, or **Owner access** ranks above it. With no matching source, the page stays hidden from the member. A role held in the parent organization does not count, since access requires the role in the organization whose page it is.